**Decision Guide: How Spring.new Picked a Model and a Host**

Spring.new, a platform on which business teams build applications from natural language prompts, evaluated multiple AI models and selected Claude on Google Cloud's Vertex AI. Anthropic's customer story gives three reasons, and each one answers a different question. The story does not name the Claude model version that was evaluated.

**Question 1: Does the model write working code and call tools correctly?**
In Spring.new's evaluation, Claude consistently delivered functional code for complex, multi-step development tasks, and it executed tool calls accurately. CEO Amitay Gilboa said: "With Claude it was about the alignment of the model to the user input and the stability we have with building code and executing tool calls."

**Question 2: Will enterprise customers trust the environment?**
Spring.new's customers required enterprise-grade security, and running Claude on Vertex AI provided it. In Gilboa's words: "Google Cloud helps us gain trust with enterprise customers. It's about building trust and allowing them to know they're doing something new but in a safer environment."

**Question 3: Is the infrastructure fast enough and able to scale?**
Infrastructure performance also shaped the decision. CTO Samuel Stankiewicz commented on throughput: "Vertex AI improves every day in terms of tokens per second. It's amazing." The customer story says this combination creates the responsive user experience that natural language-to-app workflows need.

The three reasons, under the names the story gives them, are reliable code generation and tool execution, enterprise security and compliance, and performance and scalability. The first concerns Claude itself, while Spring.new's executives tied the second and third to Google Cloud and Vertex AI.